**Temporary startup problems that no longer end a run**

A temporary problem at startup used to make a run fail in Claude Code on the web. The notes for version 2.1.345, dated December 10, 2026, said that most such runs, though not every one, now got a retry. The improvement concerned trouble while starting, and it covered the one-time, Run now and API-triggered kinds of scheduled task run.